A property-management startup once prototyped an agent that controlled a whole desktop, and it is now rebuilding the agent to work only inside rental-listing websites. The lead developer assumes that having access to page structure removes the old worries about slow steps, misread screens, and hostile text, so he plans to delete those items from the risk list.

They should stay. The browser use tool (`browser_toolset_20260801`) lets Claude work with webpages through both their structure and screenshots, but it inherits three general agent limitations from the computer use tool: latency, vision accuracy, and prompt-injection risk. Prompt injection matters because Claude reads live webpages, and everything a page supplies is untrusted input while the actions Claude takes can have real effects. For the listing agent, that means allowing time for each step, checking screenshot-based actions, and treating text written by a listing's author as untrusted.